Three blocks in a row, or twenty over the course of a session, are the thresholds at which Claude Code returns to manual approvals because Claude isn't making progress. Short of that point, Anthropic says, a blocked action usually leads Claude to find a safer route by itself or to ask the user for permission directly. The blocks come from the classifier that reviews each tool call in auto mode.